`ANSWER-KEY.md`, `single_loop/` and the earlier example run all went unseen by the agent that did the work in the second recorded support-desk run of anthropics/single-agent-loop-kit. Its instructions were the runbook prompt with one departure. Rather than the returns fold tried in the first run, the person wanted only step 4 applied, with `diagnostics` called as a tool. The agent was Claude Code, and the record is the kit's as-tool example run of 2026-10-09.